**Q: Beginner here. After I pull the plotting code out of Claude's answer, how do I run it, and what happens if there wasn't any?**

Check for code first, then run it. The Claude Cookbook recipe "Using Haiku as a sub-agent" (March 13, 2024) does it this way in Python:

```python
matplotlib_code, non_code_response = extract_code_and_response(generated_response)
print(non_code_response)
if matplotlib_code:
    exec(matplotlib_code)
else:
    print("No matplotlib code found in the response.")
```

Here `generated_response` is the text Claude returned, and `extract_code_and_response` is the recipe's helper, which returns the code between `<code>` and `</code>` tags (or `None` if a tag is missing) along with the prose. The `if` keeps `exec` from running when nothing was extracted.

`exec` appears here for demonstration only. Production code should run model-generated code in a sandboxed environment.